Custom Connectors link Claude to remote MCP (Model Context Protocol) servers, which are servers hosted on the internet that expose tools, prompts and resources. Claude is not limited to one such link: several remote MCP servers can be connected at the same time. Each one is added as its own Custom Connector by opening Settings, choosing "Connectors", clicking "Add", selecting "Add custom connector", and entering that server's URL.